The /revise-claude-md command belongs to CLAUDE.md Management, a plugin in the Claude marketplace. It suggests updates to whichever file is appropriate, either a CLAUDE.md file or a .claude.local.md file. The plugin's usage instructions say to run it after a productive session in order to capture new insights:

```
/revise-claude-md
```